**Q: Our marketplace is already in a public GitHub repo. Do I have to download it as a zip just to validate it for claude.ai?**

No. The Claude Plugins API (Claude Enterprise organizations only) offers two validation endpoints, and you pick by where the marketplace lives. For a public GitHub repository, call Validate Plugin Marketplace Repository, which checks the repository itself. The other one, Validate Plugin Marketplace Archive at `POST /v1/organizations/plugin_marketplaces/validate_archive`, is meant for a marketplace that you upload as a `.zip` of its directory. Since yours is public on GitHub, the repository endpoint is the fit, and the zip step is unnecessary.